**Annotated code: two turns of a message thread with different output limits**

The Python program below asks `claude-opus-5-6` for a brief triage and then for a longer write-up. It uses a message thread, the Claude API beta feature that keeps a conversation on the server between requests. Values that must match across the thread sit in one dictionary.

```python
client = anthropic.Anthropic()

shared = {
    "model": "claude-opus-5-6",
    "cache_control": {"type": "ephemeral"},
    "betas": ["message-threads-2026-08-12"],
}

first = client.beta.messages.create(
    **shared,
    max_tokens=1024,
    system="You triage bug reports for a mobile app.",
    messages=[{"role": "user", "content": "The app freezes on login."}],
    thread={"type": "create"},
)

second = client.beta.messages.create(
    **shared,
    max_tokens=2048,
    messages=[{"role": "user", "content": "Write up the likely causes in detail."}],
    thread={"type": "continue", "previous_message_id": first.id},
)
```

*The `shared` dictionary.* Turn 2 has to repeat `model`, the top-level `cache_control` and `betas` with unchanged values. Unpacking one dictionary into both calls prevents them from drifting apart.

*`system`.* It appears on turn 1 only, as `tools` would. The thread keeps both, so the continue request omits them.

*`messages` and `thread`.* Turn 2 holds just the new message, and `previous_message_id` links it to the first response through `first.id`.

*`max_tokens`.* Both turns send it, with different values. It is a free field, in the same group as `stop_sequences`, `stream`, `metadata` and `service_tier`, all of which may change between turns.

*If server-side fallback is added.* The `fallbacks` field must be sent on every request of a thread or on none of them, which makes `shared` the right place for it. Attaching it to a single turn breaks that rule.